**Tunnel OAuth configuration at a glance**

**Tunnel OAuth configuration** keeps an MCP server's OAuth URLs in a Claude Enterprise connector setting. The authorization server's metadata and the MCP server's `/.well-known/oauth-protected-resource` document stay as they are. It is the MCP tunnel method to pick when:

- clients on your own network read either document to sign in;
- you can't edit both documents;
- you prefer that they contain no tunnel hostnames; or
- the authorization server adds its own issuer to the redirect after sign-in, as Keycloak does.

The cost is a new connector, so members who were connected must connect again.